A developer who has just inherited a half-built Zoom integration opens the settings file and finds it empty. She wants one list of the values her deployment will need before she goes looking for them.

The partner-built Zoom plugin for Claude, in the GitHub repository anthropics/knowledge-work-plugins, has that list. The plugin helps plan, build and debug Zoom integrations, and its RTMS skill includes the reference file `skills/rtms/references/environment-variables.md`, titled "Zoom RTMS Environment Variables."

The file has three parts. A table of standard `.env` keys shows, for each variable, when it is required, what it is used for and where to find it in Zoom Marketplace. A list follows of optional connection-tuning variables, such as `RTMS_CONNECTION_TIMEOUT_MS`. A closing note says to choose one credential mode per deployment: OAuth or Video SDK credentials.